Planning next semester, a consumer protection clinic professor notices she has trimmed almost every demand letter her students wrote. She has also sent drafts back to one student several times over the same missed service requirement. She wonders how to act on each.

The supervisor-review-queue skill in Anthropic's Claude for Law School Clinics plugin (legal-clinic) holds student work for professor approval when the clinic uses the "formal review queue" supervision style, and it says "The queue is also data." It distinguishes two patterns. A pattern in returns, items sent back with a note, such as "Student X keeps missing the service requirement", is a coaching conversation. A pattern in edits, such as "Everyone's demand letters are too long", is a `/ramp` update for next semester. So she talks with the one student directly and addresses letter length through a `/ramp` update for next semester.